**Q: My agent has about 60 tools and I want strict tool use on every one of them. Which model allows that in a single request, Claude Opus 5.5 or Claude Opus 5.6?**

Claude Opus 5.6. Its schema complexity limits are higher than those of Claude Opus 5.5, and one request can include 256 strict tools. Claude Opus 5.5 allows 20, so your 60 exceed the older model's limit and fit within the newer one's.

Review the schemas when you switch. With strict tool use or structured outputs, Claude Opus 5.6 returns a 400 error for most keywords that aren't part of JSON Schema, such as `nullable`, even where Claude Opus 5.5 accepts them.